Claude-issued auth (beta), which lets Claude sign members in to connectors under Enterprise-managed auth on Team and Enterprise plans, has four prerequisites. The connector's provider must support Claude-issued auth. An admin of the connected service must be able to add a trusted issuer to the workspace, and this can be the Claude admin. Each user's Claude email must match the email on their account in the connected service, because users are matched by email. Finally, some providers have requirements of their own, such as SSO on their side, so admins should check the provider's setup guide.